**Matching versus mismatched lifetimes on the final block**

What happens if older code still marks the last content block for caching while newer code asks the Claude API to cache at the request level? The answer depends on the TTL, the lifetime of the cache entry. Equal TTLs are accepted, and the request-level setting adds nothing. Unequal TTLs, as shown below with 1 hour against the 5-minute default, produce a 400. The request-level setting is automatic caching, enabled by top-level `cache_control`.

```json
{
  "cache_control": {"type": "ephemeral", "ttl": "1h"},
  "messages": [{"role": "user", "content": [
    {"type": "text", "text": "Next step?", "cache_control": {"type": "ephemeral"}}
  ]}]
}
```